A C programming course offers a question box in its Python-based lab tool. The instructor's script appends every streamed reply to the chat history, whether it finished or was stopped partway by a safety classifier.

The Anthropic Python SDK handles such a streaming refusal with a check after the stream:

```python
client = anthropic.Anthropic()
messages = [{"role": "user", "content": "How do I prevent buffer overflows in C?"}]

with client.messages.stream(
    model="claude-opus-5-6",
    max_tokens=1024,
    messages=messages,
) as stream:
    for text in stream.text_stream:
        print(text, end="", flush=True)
    response = stream.get_final_message()

if response.stop_reason == "refusal":
    messages.pop()
    print("\n[This response was stopped. Try rephrasing your message.]")
else:
    messages.append({"role": "assistant", "content": response.content})
```

`stream.text_stream` yields the text as it arrives, and `stream.get_final_message()` returns the message with its stop reason, which is known only at the end. On `"refusal"`, `messages.pop()` drops the declined turn, because leaving it in would bring more refusals from `claude-opus-5-6`. Otherwise the reply joins `messages` as an assistant turn.